The Dreams API, part of the Claude API, is in research preview. Its request and response shapes are volatile, and they may change without the deprecation period that applies to stable endpoints. The API covers dreams, asynchronous jobs that read a memory store and past sessions and write a reorganized version of the store, and includes endpoints such as `POST /v1/dreams/{dream_id}/cancel`.